**Q: After an action finishes in the Claude Agent SDK email agent demo, how could it hand back a chart or table component, and what must it always return?**

In the demo's undated UI state proposal, the action returns an `ActionResult`, and the new optional `components` field holds the component instances. Two fields are mandatory: `success`, a boolean, and `message`, a string. The rest are optional: `data`, `components`, `suggestedActions` (an array of `ActionInstance`) and the boolean `refreshInbox`.

```typescript
interface ActionResult {
  success: boolean;
  message: string;
  data?: Record<string, unknown>;
  components?: ComponentInstance[]; // NEW
  suggestedActions?: ActionInstance[];
  refreshInbox?: boolean;
}
```

Each `ComponentInstance` consists of an `instanceId`, a `componentId` and a `stateId`. Since `components` belongs to a proposed design, don't count on it as a delivered feature of the demo.